Timing logs from a Claude API application consist of per-call timestamps and the `usage` objects returned in API responses. For latency work, these records are rolled up per task, so all the calls that one task makes are viewed together. The logs describe requests the application has already made, which means they supply real latency numbers with no additional API spend.